`github_repository_id` and `github_repository_owner_id` are Terraform variables used by the team CI identity example for the Anthropic Terraform provider on the Claude API. You declare and set both yourself, as strings, even though the values are numeric GitHub IDs of the repository and its owner. The command below finds them; substitute your repository's full name. The first value printed is the repository's ID and the second is the owner's.

```bash
gh api repos/example-org/research-agents --jq '.id, .owner.id'
```